Spaces in the middle of an ASCII string do not trigger encoding when an MCP (Model Context Protocol) client copies a tool parameter into an HTTP header: `"us west 1"` is sent as `Mcp-Param-Region: us west 1`, just as `"us-west1"` is sent as `Mcp-Param-Region: us-west1`. When the parameter is the empty string, the header is still present and its value is empty. These are value encoding cases for the `Mcp-Param-{Name}` headers of SEP-2243 (Streamable HTTP transport, created 2026-02-04), a Final proposal that omits later protocol changes.